**Skills view in Claude Tag analytics**

The Skills view is a part of Claude Tag analytics that was added in Claude Code 2.1.311, released October 26, 2026. It shows how often Claude runs each attached skill in Slack channels, and it shows which attached skills go unused. Usage links in admin settings were added along with the view.